**Q: Say I want a before-and-after post but only send one photo. What does the social-content-engine skill do about the missing picture?**

Its worked example in Anthropic's small-business plugin shows a slot inventory step before Canva generation, which compares a template's image slots with the photos supplied. When the template has more slots than photos, Claude asks the owner how to resolve it:

```
The before-and-after template has 2 image slots — Before_Image and
After_Image. You sent me one photo (kirby_after.jpg). How should I fill
Before_Image?

  1. You send me the before photo
  2. Switch to a single-image template for this post
```

The owner of the sample HVAC company finds the before shot. Without the check, the example notes, the empty slot would have rendered a stock landscape and the post would have looked finished.